**Just confirming before I script around it: if my skill is called my-skill and it passes the checks, skill-creator's packaging script gives me `my-skill.zip` with the subfolders intact?**

Correct. The skill-creator guide, part of the plugin-dev plugin in Anthropic's `anthropics/claude-plugins-official` repository, says that when validation passes, `scripts/package_skill.py` creates a zip file named after the skill, and `my-skill.zip` is the example it gives. The archive includes all of the skill's files and maintains the proper directory structure for distribution. The condition matters for your script: a zip file appears only when the automatic validation step succeeds.